When an end customer isn't eligible for Enterprise Frontier Safeguards (EFS), or receives neither EFS nor zero data retention (ZDR) from a platform serving Claude, the platform doesn't apply the eligibility mark. A user profile is needed anyway, so the platform creates it if the customer lacks one. Each request for this customer carries that unmarked user profile's ID and is sent through the workspace without EFS.